**`TeammateIdle` and `TaskCompleted` decision control**

`TeammateIdle` and `TaskCompleted` are Claude Code hook events that accept either an exit code or a top-level `decision`. Exit code 2, or `decision: "block"` in the JSON output, keeps the teammate working or the task open. Returning `continue: false` makes the teammate go idle. One exception applies: Claude Code ignores `continue: false` on a `TaskUpdate` call.